**`sshTransport` in Claude Desktop on 3P**

`sshTransport` ("SSH connection engine") is an enum key in Claude Desktop on 3P, available since version 1.52386.0. It determines how Code connects over SSH: through the OpenSSH `ssh` program on the device or through the app's built-in SSH library. The accepted values are `auto`, `system-openssh` and `builtin`. Leaving the key unset or choosing `auto` normally results in OpenSSH. The exception is on Windows devices, where a host that was already reached with the built-in library stays on that library. Set `system-openssh` or `builtin` to get one engine on every host.